**What a business owner receives from a report run**

A short summary in the chat comes first and an XLSX spreadsheet workbook comes second, each time a report is run. The summary is treated as the main deliverable, while the workbook serves as an appendix behind it. This two-part arrangement is what Claude is instructed to follow by the output template of report-builder, a skill in Anthropic's small-business plugin in the GitHub repository anthropics/knowledge-work-plugins.